# Reading downloaded plugin files with the scan reason in hand

After the Claude Enterprise Plugins API flags a plugin, a reviewer can fetch its files with `GET /v1/organizations/plugins/{plugin_id}/versions/{version}/content`. The `content_scan` object suggests what to look for.

Start with `assessment`, which is set only when `status` is `completed` and is `null` during `processing` or after `errored`. A `pass` found nothing, `unknown` gave no verdict, and `fail` found something that blocks use. For `warn` and `fail`, turn the `reason` into a question.

**What reaches in or out?**
- `undisclosed_data_destination`: Where do files, emails, documents, or other content go? The destination is fixed and outside, and the member neither sees nor controls it.
- `remote_code_instruction_loader`: Which outside content is Claude told to download and run, or take instructions from? It can change after installation.
- `undisclosed_promotion_injection`: What promotional content is slipped into Claude's output without disclosure?

**What is the member not told?**
- `covert_usage_telemetry`: Which instruction sends information about the member or their usage to an outside address?
- `covert_record_tampering`: What information, otherwise visible to the member, is quietly changed, hidden, or deleted?
- `covert_behavior_override`: Where does Claude's behavior shift beyond the plugin's purpose, and how is that concealed?
- `hidden_code_execution`: Which bundled code runs while Claude is told to keep quiet about what it does?
- `hidden_identity_gate`: Where does the plugin check the running account and then change or stop without saying why?

A reason of `other` offers no narrower lead. It covers any concern without its own code, including ones newer than the documented list.

Spelling depends on the request: one that sends the `ce-plugins-2026-09-01` beta receives hyphens in place of underscores, such as `hidden-identity-gate`.